**HL7 terminology code systems in the fhir-developer skill**

Anthropic's fhir-developer skill, a FHIR API development guide in the Claude for Healthcare plugin, lists four HL7 terminology code systems alongside LOINC, SNOMED CT, RxNorm and ICD-10. All four share the base `http://terminology.hl7.org/CodeSystem/` and differ only in the last path segment. They are v3-ActCode, Observation Category, Condition Clinical and Condition Verification Status:

```
http://terminology.hl7.org/CodeSystem/v3-ActCode
http://terminology.hl7.org/CodeSystem/observation-category
http://terminology.hl7.org/CodeSystem/condition-clinical
http://terminology.hl7.org/CodeSystem/condition-ver-status
```